Cameras at a self-storage business capture 1600×1200 px photos of unit doors, and the developer wants a small lookup table telling him whether Claude will shrink them before locating the padlocks. Each Claude model belongs to a resolution tier, and each tier sets two image limits on the Claude API:

| Tier | Maximum side | Visual token budget |
|---|---|---|
| Standard | 1,568 px | 1,568 tokens |
| High-resolution | 2,576 px | 4,784 tokens |

Visual tokens measure an image's cost as `⌈width / 28⌉ × ⌈height / 28⌉`. His photos cost 58 × 43 = 2,494 tokens. A standard-tier model resizes them, since 1,600 px is over the edge limit and 2,494 is over the budget. A high-resolution-tier model has room on both counts and leaves them at full size. The number 1,568 appears twice on the standard tier, once in pixels and once in tokens, and the two are separate checks.